**Avoiding refused MCP traffic when replacing a tunnel's only certificate**

MCP traffic is refused by any tunnel that has no certificate. For a tunnel with a single CA certificate, archiving it before its successor is registered would therefore leave a gap. The Anthropic Terraform provider's documentation advises having the new certificate registered before the old one is archived, which is done by adding this block to the `anthropic_beta_tunnel_certificate` resource:

```terraform
lifecycle {
  create_before_destroy = true
}
```